GrowthX, a plugin in the Claude plugin marketplace, covers more than drafting. Its listing states that the plugin is also used to keep the Context current, plan the strategy, analyze the site and read reports. "Context" is written with a capital letter in the listing, as a named item that the plugin keeps up to date. According to the listing, these four tasks run through the GrowthX connector.